Ninety days is the lifetime that `openssl x509 -req ... -days 90` gives the server certificate of a manually provisioned MCP tunnel (Claude Platform research preview), and this mode has no cert-renew CronJob. The replacement has to be signed with the private key of the operator's own CA, whose certificate, `data/ca.crt`, the operator registered in the Claude Console by hand. For that reason, durable and secure storage is needed for `data/ca.key`.